Claude for PowerPoint can turn a table into a two-by-two matrix, which is a quadrant chart defined by two axes. The user names the axes and asks for the plot, for example: "Turn this table into a two-by-two matrix with revenue scale on the x-axis and growth rate on the y-axis. Plot each company based on the data in the table." Claude builds the chart from native shapes and positioned labels. The user can then reposition labels, adjust axes, or add a new company without rebuilding the visual.